Four recurring jobs come up when an Android app uses Zoom Contact Center: opening chat, opening video, offering a scheduled callback, and cleaning up afterward. Kotlin samples for all four are collected under the heading "Android Service Patterns" in an examples file that belongs to the Contact Center skill of the Zoom plugin for Claude. That partner-built plugin lives in the anthropics/knowledge-work-plugins repository on GitHub, and it is meant for planning, building and debugging Zoom integrations.